To see how hooks and spawn requests ended during an orchestrator shutdown in a Claude Code self-hosted environment (public beta, Team and Enterprise plans), find the `[runner:orchestrator] stop summary:` log line, which tallies them by outcome. A draining shutdown ends when the outstanding poll and all hooks complete, or when the time limit expires and the remaining hooks receive `SIGTERM` as the orchestrator exits. Sending `SIGINT` or another `SIGTERM` skips the wait. This draining after the first `SIGTERM` comes from starting the orchestrator with `--shutdown-drain-sec`, which needs Claude Code v2.1.299 or later.